Skills, inference hooks, and the Compliance API each have specific Business Associate Agreement (BAA) coverage under the unified HIPAA configuration on Claude Enterprise plans. For Skills, only storage of skill files is covered, when an Owner has Skills on; actions that skills drive aren't, and protected health information (PHI) must not go in skill names. Inference hooks are covered once an Owner has set them up, but the endpoint that receives requests isn't. The Compliance API is covered for chat, local session, and cloud session records.